**Which platforms carry Claude Mythos 5.2?**

*Our org is verified. Need the platform list and IDs.*

Use `claude-mythos-5-2` on these:

- The Claude API
- Claude Models on Google Cloud (Anthropic managed)
- Claude Models on Google Cloud (Google managed)
- Claude in Microsoft Foundry, on Anthropic infrastructure

Amazon Bedrock has Claude Mythos 5.2 as well, but only through the `bedrock-runtime` endpoint and with an inference profile ID, for example `global.anthropic.claude-mythos-5-2`. The model is limited to organizations verified through Anthropic's verification programs, such as the Cyber Verification Program, a condition you've already met.